An IT technician at a university is about to wipe a departing ecologist's workstation. The ecologist assumes her AI-assisted analyses are stored online under her login. If she did them in the standalone Claude Science app, they are not. That app saved projects, chats, and saved files on the computer or server where it was used, not in the Claude account.

The work isn't deleted when app access ends, but it can't be opened in the app afterward, and it doesn't move to Claude automatically. The technician should not erase that computer or delete the `.claude-science` folder (or any other data location she chose), because it may hold the only copy. The ecologist can upload a copy to Claude from that computer at claude.ai/move-claude-science; on Team and Enterprise, her admin may need to allow this first.